The minimum cacheable prompt length is the smallest prompt that the Claude API will cache, and on Claude Haiku 5.5 it is 512 tokens. Claude Haiku 4.5 required 4,096 tokens. A prompt whose length falls between the two thresholds, and that sets `cache_control`, is cached on Claude Haiku 5.5. No code change is needed when migrating to benefit from the lower minimum.